Rahul is a data engineer at a retail chain who has been saving each message from Anthropic as one undivided block of text. He wants a proper table instead and needs to know which columns to plan for.

The messages are review notices, which Anthropic sends to an organization about its review cases or about the organization as a whole. Get Review Notice, the beta Compliance endpoint `GET /v1/compliance/review/notices/{notice_id}` of the Claude API, returns a `BetaComplianceReviewNotice` object on a successful (200) call. The example response has eight fields:

- `id`
- `case_ids`
- `created_at`
- `kind`
- `message`
- `organization_id`
- `respond_by`
- `type`

Rahul can use those names as his starting columns. In the example, `case_ids` is an array and `kind` is a nested object, so neither is a plain string. An Admin API key with the `read:compliance_review_cases` scope can fetch the notice.